The `type` field at `$entry->result->type` acts as a gate when the Claude PHP SDK reads a message batch. `'succeeded'` is only one of its values; the others are `'errored'`, `'canceled'` and `'expired'`. Because any entry may carry one of those three, the pattern is to compare `type` with `'succeeded'` first and to touch `$entry->result->message` only inside that branch.

```php
foreach ($client->messages->batches->resultsStream($batch->id) as $entry) {
    if ($entry->result->type === 'succeeded') {
        $message = $entry->result->message;
    }
}
```